SDK-specific spellings apply to several agent fields in Claude Managed Agents (beta):

| Field | Spelling by SDK |
| --- | --- |
| `system` | Ruby: `system_`; C#, Go: `System` |
| `mcp_servers` | Java, PHP: `mcpServers`; C#: `McpServers`; Go: `MCPServers` |

C# and Go capitalize other fields as well, including `Name`, `Model`, `Tools`, `Skills` and `Multiagent`. The MCP server list is a field on which those two languages disagree.